An online furniture retailer uses self-hosted Claude Managed Agents for order support, with its servers reaching the database through Azure's built-in connection pooler. The team is planning the move to release 0.20.0 and wonders whether the pooler version must change before or after.

The pooler is PgBouncer, and if it runs in transaction mode, neither order is safe. Release 0.20.0 requires PgBouncer 1.26 or later in that mode, and with an older one, agents' sessions can end permanently. The old release has the opposite problem, since it can stall behind 1.26 or later.

The way through is to leave transaction mode ahead of the upgrade, using either a direct database connection or PgBouncer's session mode. The team upgrades in that state. Once they are sure they will stay on 0.20.0, they can go back to transaction mode, provided PgBouncer is 1.26 or later.